**Full history and stored conversations with Claude Sonnet 5.6**

The full history is what you send when a conversation changes models, a step in every Messages API migration to Claude Sonnet 5.6. Stored conversations have their own rule: replay them through the account that produced them. That replay step is on the checklist for Claude Sonnet 5, Sonnet 4.6, Sonnet 4.5, Sonnet 4, and Haiku 4.5, and is absent for Claude Sonnet 5.5 and Haiku 5.5.